The recovery test request in Inference hooks (Claude Enterprise) takes the form of a prompt. Anthropic sends it to your AI security server after a circuit breaker trip to learn whether the server is working again. Because it is a prompt, a server that handles only file checks, which are in beta, must answer it too. The breaker resets on its own only when the response is a valid verdict, either allow or deny.